Connectors, Plugins, repositories, credentials, and domains can be grouped under one name so that Claude can use them in Slack, either in a Slack channel or in a Slack workspace. That named grouping of access is what the Anthropic Terraform provider's reference page for the `anthropic_beta_claude_tag_bundle` data source calls a Bundle.